**Build log: three days with a bike shop's shopping agent**

**Monday.** Cloned Claude for commerce, the open-source blueprint for shopping and merchant agents on Claude, and installed its Claude Code plugin. We have no agent at all, so the first command was:

```text
/scaffold-commerce-agent
```

It questioned me about our stack and played its plan back before generating anything. The command can scaffold a shopping agent, a merchant agent, or both on the reference packages. I picked the shopping agent alone, since the shop owner wants the customer side first.

**Tuesday.** The agent needed one more flow, for questions about orders and returns, so I ran:

```text
/add-commerce-flow
```

Three things came out of that run. The skill for the flow was copied in, the tools that the skill calls were wired up, and the first eval cases for the flow were written.

I briefly assumed those cases meant testing was finished. They don't. `/add-commerce-flow` authors starter cases for the single flow it adds, and building the suite is a different command's job.

**Wednesday.** Ran that other command:

```text
/author-commerce-evals
```

This one produces the eval suite proper, in three pieces: a runner, a first batch of cases written against our own bike catalog, and a replay gate for CI.

Note for whoever picks this up: reach for `/add-commerce-flow` when you want a new flow along with its opening cases, and for `/author-commerce-evals` when you want the runner and the CI gate. The blueprint is a reference implementation and not a supported product, so this fork is ours to maintain.